**I already strip `ANTHROPIC_API_KEY` from the shell behind my Claude bash tool. Is that the only variable worth removing?**

Anthropic's Python session example removes three: `ANTHROPIC_API_KEY`, `ANTHROPIC_AUTH_TOKEN` and `ANTHROPIC_IDENTITY_TOKEN`. With the bash tool, your application runs the commands Claude requests, and unsetting all three keeps those commands from inheriting the key or either token.

```python
keys = ["ANTHROPIC_API_KEY", "ANTHROPIC_AUTH_TOKEN", "ANTHROPIC_IDENTITY_TOKEN"]
unset = [arg for key in keys for arg in ("-u", key)]
process = subprocess.Popen(
    ["/usr/bin/env", *unset, "/bin/bash"],
    stdin=subprocess.PIPE,
    stdout=subprocess.PIPE,
    stderr=subprocess.STDOUT,
    start_new_session=True,
    text=True,
)
```

The list comprehension puts `-u` in front of each name, and `/usr/bin/env` launches `/bin/bash` with those variables unset.